`after_id` and `before_id` are pagination cursor parameters in the Claude Platform Compliance API, and a value that cannot be decoded returns a 400 `invalid_request_error`. The Activity Feed echoes the value when it is neither a cursor the API issued nor a well-formed activity ID:

```text
Invalid activity_id format: 'activity_invalid123'
```

The chat and chat message endpoints name the parameter instead:

```text
Invalid pagination cursor for 'after_id'
```